Rafael has inherited a Windows meeting client from a colleague who left, and he finds two getters with nearly identical names that both seem to return something about recaps. He wants to know which one new code should call.

According to the Zoom plugin in Anthropic's knowledge-work-plugins repository, `IMeetingAICompanionController` in the Zoom Meeting SDK for Windows exposes three helpers. `GetMeetingSmartSummaryHelper()` returns `IMeetingSmartSummaryHelper`, the legacy smart summary API, which is deprecated. `GetMeetingAICompanionSmartSummaryHelper()` returns `IMeetingAICompanionSmartSummaryHelper`, the current helper for AI-powered meeting summaries. `GetMeetingAICompanionQueryHelper()` returns `IMeetingAICompanionQueryHelper`, the current helper for AI Q&A about meeting content.

The names give Rafael a quick test: both current getters contain "AICompanion", and the deprecated one does not. For summaries he writes:

```cpp
IMeetingAICompanionSmartSummaryHelper* summaryHelper = 
    aiCtrl->GetMeetingAICompanionSmartSummaryHelper();
```

Here `aiCtrl` is the `IMeetingAICompanionController` pointer.